A platform engineer named Tomasz worries that one of his developers could write a personal rule list and wipe out the built-in safety rules Claude Code uses when a classifier approves actions. He also wants a few actions blocked no matter what anyone adds.

The example `settings-hipaa.json` in the anthropics/claude-code repository handles the first worry. It pins `"$defaults"` in three auto mode lists: `environment`, `soft_deny`, and `hard_deny`. With the pin in place, a developer's own list adds to the built-in entries and can't replace them.

The second goal needs a different key. The HIPAA settings example README notes that a developer's `allow` entry can still override a `soft_deny` entry. Anything that must always be blocked therefore belongs in `permissions.deny`, which is where Tomasz puts his short list.